An analyst at a fitness-app company, Marco, sees overall retention slipping. He suspects the average hides something, perhaps one group of recent signups pulling everyone down.

Looking past single numbers is part of the trend analysis step in the metrics-review skill, which ships in the Product Management plugin in Anthropic's GitHub repository anthropics/knowledge-work-plugins. After examining each key metric separately, the skill has Claude identify correlations through three questions:

- Do changes in one metric correlate with changes in another?
- Are there leading indicators that predict changes in lagging metrics, meaning early-moving numbers that foreshadow later-moving ones?
- Do segment breakdowns reveal that an aggregate trend is driven by a specific cohort, that is, one particular group of users?

The third question matches Marco's suspicion. When a product analytics tool is connected, the skill tells Claude to pull segment breakdowns if they are available.